**Prefill replacement starts with a final `user` message**

A prefill is `assistant` text at the end of `messages` that Claude continues. Only Claude 4.5 and earlier models accept one (unless retired on the platform in use), and all other models return a 400 error. Replacing it in a Claude Messages API request takes two moves. First, make a `user` message the last entry in `messages`. Second, pick a technique by goal: structured outputs for JSON that follows a schema, or a system prompt instruction for another format or for an answer with no preamble.

```python
messages=[{"role": "user", "content": "Can you describe LLMs to me?"}]
```